**A placeholder where the token would go**

An architecture studio is setting up a Claude agent that pulls task lists from a remote project-tracking server. The developer drafts the agent's definition, types a placeholder for the server's login token beside the address, and plans to substitute the real value at deploy time.

Claude Managed Agents makes that substitution unnecessary. Model Context Protocol (MCP) servers, which expose tools that Claude can call, are declared on the agent. Credentials arrive separately: each session supplies them by referencing a vault, so secrets stay out of the agent definition. The developer declares the tracking server on the agent, drops the placeholder and has every session reference a vault.

The Messages API works differently, taking `mcp_servers` and a matching `mcp_toolset` on each request. MCP connector support in Managed Agents is in beta for all models on the Claude API, Claude Platform on AWS and Claude Models on Google Cloud (Anthropic managed).